A seminar-style clinic's supervisor has chosen the most hands-off setting for client letters, where students draft and the tool only gives feedback. Before her students meet it on Monday, she would like to experience it herself.

The `/legal-clinic:build-guide` skill, in the legal-clinic plugin of Anthropic's claude-for-legal repository, offers this once the guide is written. It proposes a test run of `/legal-clinic:draft` with a sample client letter under the configured pedagogy posture, the setting (`assist`, `guide` or `teach`) that decides how much the skill does versus the student.

The run happens only if she says yes. The skill then tells Claude to simulate the drafting skill reading the guide she just wrote and producing output under that posture. Claude is to walk through one full cycle, so she sees exactly what a student would see.